A developer who needs a full C++ program that brings up the Zoom Video SDK on Windows and enters a session can find one among Anthropic's public GitHub files. The `knowledge-work-plugins` repository holds a partner-built Claude plugin for planning, building and debugging Zoom integrations, and that plugin's video-sdk skill has a folder of Windows examples. One of them supplies the whole program as `main.cpp`, covering both SDK initialization and the join. The example is titled "Session Join Pattern".